**Q: Once I accept a plan in Claude Code, it runs to the end with no more interruptions, right? And can I tell afterward what it did?**

Not necessarily without interruptions. After you review and accept a plan from Plan Mode (the mode in which Claude researches your codebase and proposes a plan without editing source files), Claude works through it. Depending on your permission mode, it may check in with you along the way. In Manual mode, for example, it asks each time it wants to edit a file or run a command, while Auto mode has no routine permission prompts.

As for the second question, yes: at the end you can see exactly what Claude did and how it reached its conclusions.